**Slugs and UUIDs in what a tool returns**

Slugs and UUIDs are examples of the semantic, stable identifiers that a tool should return to Claude, in preference to opaque internal references. This is half of designing a high-signal tool response for the Claude API. The other half is field selection: include only what Claude needs to reason about its next step. A bloated response wastes context and makes it harder for Claude to extract what matters.